For the payables side of a company's finances, Claude can draw on six tools once BILL is connected. Two are named for bills, `payables_get_bill` and `payables_list_bills`. Three are named for payments: `payables_get_payment`, `payables_list_payments` and `payables_find_payment_by_confirmation`. The sixth, `payables_list_recurring_bill_templates`, is named for recurring bill templates. Together they form the payables group of the BILL integration in the Claude marketplace.